**Q: I saw that Claude Opus 5.5 solved about 97% of SWE-bench Pro tasks with "low effort, then retry failures at high," against 95.3% for high effort throughout. So escalating effort is an accuracy trick, right?**

Treat it as a cost technique. The effort parameter sets how much thinking, tool calling, and self-verification the model does, and those figures come from Anthropic's runs on a SWE-bench Pro subset. Most of the small gain comes from giving failed tasks a second attempt at all. Take one `high` run and re-run its failures at `high`, and the score is about the same, for more money. What starting at `low` delivers is the price: about $0.17 USD per task, failed attempts included, compared with $0.29 for a single pass at `high`. Adopt the policy for that saving.